Explaining a planned research project to others calls for material in several formats, so one workflow produces a slide deck (`Presentation_3slides.pptx`), a written summary (`Summary_1page.pdf`) and a pitch script (`Elevator_Pitch.txt`). For the supporting literature it produces `Key_Papers.pdf`, which annotates 30-50 papers and sorts them into Ideation, Technical, Impact and Pivots. These files sit alongside the core documents in the final package of Skill 9, the Meta-Framework of the scientific-problem-selection skill in Anthropic's bio-research plugin (knowledge-work-plugins repository).